A developer at a choir-management app fears that a plain `terraform destroy` would take out far more than intended. The goal is narrow: strip Anthropic's permissions from a retired Google Cloud bucket and touch nothing else.

For customer-owned storage in Enterprise Frontier Safeguards (EFS, in beta), which keeps Sealed Safety Data in your own bucket, target the five grant resources. Run this only after stopping any pipeline that applies the setup file and after the Anthropic account team confirms that Anthropic has stopped using the bucket. Replace each `-var` with your last apply's value:

```bash
terraform destroy \
  -target=google_storage_bucket_iam_member.object \
  -target=google_storage_bucket_iam_member.list \
  -target=google_storage_bucket_iam_member.bucket \
  -target=google_storage_bucket_iam_member.review_object \
  -target=google_storage_bucket_iam_member.review_bucket \
  -var "project_id=acme-claude-storage" \
  -var "project_number=123456789012" \
  -var "organization_id=8a3f2c1e-5b7d-4e9a-a1c6-2f4e8d0b7c35" \
  -var "bucket_name=acme-claude-retention" \
  -var "region=us-east5"
```

Read the plan before accepting it. It must add and change nothing, and destroy only `google_storage_bucket_iam_member` resources.